**Analytics** is a tab in the Claude for Government tenant admin portal, where tenant administrators see usage and estimated spend across their organizations. The page is in beta. When it opens, it loads the last 30 days of figures, and the administrator can change the days from there. If the **Analytics** tab doesn't appear in the tenant admin portal, the tenant administrator should contact their Anthropic representative.